**Shorten date range** is the button that lets a Claude Desktop on third-party (3P) user trim an export that exceeds the import limit of 20 GB or 5,000,000 files, but the dialog doesn't always offer it. Without it, the user deletes sessions from the last 30 days that they no longer need and runs the export again. One step comes before any deletion: a deleted chat takes its live artifacts, designs, and slide decks with it, so the user first saves a copy of each needed one on the old device.